**Q: I'm a new IT admin and people keep asking me for Claude Cowork. Has anyone with enterprise experience said what has to be in place first?**

Justin Spratt of Quantium, an Australian AI and data analytics company that deploys AI agents for large enterprise clients, addressed this in a Claude Enterprise customer Q&A with Anthropic. His view is that a good Cowork rollout depends on admins actually setting up roles for knowledge workers, so that agents can act autonomously. Cowork is the Claude product that gets access to local files and completes tasks on its own for non-technical knowledge work. Spratt put the role setup ahead of the security controls: "Once that mapping exists, the information security guardrails fall into place."